**Q: Fusion connector rules for building from a drawing in rfq-to-quote?**

For path C2, where the model is built from the drawing, Claude for Manufacturing's `rfq-to-quote` skill has Claude read `design-space-explore/reference/cad-adapter.md` first. That file covers the create-from-scratch calls and the connector behaviors that lose calls or plant foreign geometry. The skill singles out five rules as mattering most:

- Every script defines `run(context)` and prints what it needs back.
- Inspection calls are `readOnly: true`.
- Each call stays under about 25 seconds.
- The Design workspace is active on every call.
- Fusion must be open with the document active, because there is no file-only path.